An insurance-claims prototype will send long policy texts along with photos of damage, and it needs results in a fixed format. Before committing to Claude Opus 4.8, the lead developer wants the model's numbers and features confirmed.

The Claude Models API response for `claude-opus-4-8` supplies them. An excerpt:

```json
{
  "id": "claude-opus-4-8",
  "display_name": "Claude Opus 4.8",
  "max_input_tokens": 1000000,
  "max_tokens": 128000,
  "capabilities": {
    "image_input": {"supported": true},
    "structured_outputs": {"supported": true}
  }
}
```

`max_input_tokens` is the context window, 1000000 tokens for Claude Opus 4.8, and `max_tokens` is the output maximum, 128000 tokens. `image_input` (vision) covers the photos, and `structured_outputs` covers the fixed format. The full response also marks `effort` as supported, including the `low` and `max` levels. Because the Models API serves live data, the developer should query it again whenever current values matter.